**A pre-selected method on Claude Code's terminal login screen**

When a developer opens the interactive login screen in the terminal, by running `/login` or during first-run onboarding, Claude Code may already have the claude.ai or Console method selected. An administrator should treat that as a pre-selection and not count on it to stop other logins on that screen. It comes from a `claudeai` or `console` value in `forceLoginMethod`. Starting with Claude Code v2.1.212, that key is honored by terminal, VS Code extension, Agent SDK and gateway logins, and also by `/install-github-app` and `claude setup-token`.